**Q: The ip-legal onboarding told me Anaqua isn't connected. I bounce between Claude Cowork and Claude Code, so how would I add it in each one?**

In Claude Cowork, go to Settings → Connectors → Add → Anaqua → sign in. In Claude Code, add the Anaqua MCP to your config or add it via `/mcp`. These steps come from the cold-start-interview skill of the ip-legal plugin in Anthropic's claude-for-legal repository. The skill tells Claude to explain how to connect any connector that shows as not connected, and it uses Anaqua, one of the IP management systems the plugin can work with, as its example phrasing. The plugin also works without Anaqua.